A contractor reviewing tools for a small events agency wants a sense of scale before recommending anything. His question is how much of Zoom's Mac developer material was actually gathered for the Zoom plugin for Claude, the partner-built plugin in anthropics/knowledge-work-plugins.

The plugin's macOS Reference Map, a file in its Meeting SDK macOS skill, answers this in a part called the Crawl Coverage Snapshot, a count of the pages captured from Zoom's sites. It records `45` docs pages and `528` API reference pages for the Zoom Meeting SDK for macOS.

In his report he can state the two figures separately, because they count different sources: 45 from the docs at developers.zoom.us and 528 from the API reference at marketplacefront.zoom.us. The map labels them a snapshot, so he should describe them as what was captured in that crawl.